**Q: Backend developer here, first week working with language models. My teammates keep using vocabulary in our Claude design meetings that I nod along to without understanding. Where can I look these words up?**

Use the Claude Platform glossary at https://platform.claude.com/docs/en/about-claude/glossary. It covers key terms and concepts for working with Claude and with language models, so its scope includes general language model vocabulary along with what applies to Claude. Keep it open during those meetings and check a term when it comes up. If you also want instruction in building with Claude, Anthropic's courses at https://academy.claude.com/courses offer step-by-step lessons.